**Custom timeouts and transports after the Python SDK 1.0 upgrade**

If a project hands the Anthropic Python SDK its own `http_client`, `Timeout`, or transport object, the package those objects come from changed with v1.0 on August 20, 2026. Code built on the `DefaultHttpxClient` helpers saw no change. Everything custom moved to the SDK's new HTTP layer, `httpx2`, an API-compatible and maintained fork of `httpx`. A project that also depends on mocking or tracing tools that patch `httpx` should invoke `httpx2.alias_httpx()` when it starts.